**When a tool-use response has no thinking block**

A Claude Sonnet 5.5 response that contains no `thinking` block, despite thinking being enabled and effort set to `"xhigh"`, can occur in normal Claude API use. Effort controls how hard the model thinks, but a high value doesn't force reasoning on every request, including requests with tools. Filter `response.content` by block type before relying on one, and resend the request a few times when your code depends on having it. The cause is adaptive thinking, the mode set by `{"type": "adaptive"}`, which occasionally skips the step. A Python SDK check:

```python
thinking_blocks = [b for b in response.content if b.type == "thinking"]
if not thinking_blocks:
    print("No thinking block this time; retry the request.")
```